An archive is the one case where a plain file object is the right thing to hand the Anthropic Python SDK when creating a plugin in a Claude Enterprise organization:

```python
client = anthropic.Anthropic()

with open("dist/sales-toolkit.zip", "rb") as archive:
    plugin = client.organization.plugins.create(files=[archive])
```

Loose files are different. Passed bare, each goes out under its base name, so `.claude-plugin/plugin.json` shrinks to `plugin.json` and is not found. Write `files=[(".claude-plugin/plugin.json", manifest), ("skills/account-research/SKILL.md", skill_md)]`, where `manifest` and `skill_md` are open files, so that the Plugins API method `client.organization.plugins.create` transmits the full paths.